A finance operations developer named Wei shows invoice totals in a Claude Code panel and tries to style the figures with a different size and a fixed-width look. Neither the terminal nor VS Code shows any change, and he suspects a typo.

There's no typo. Wei's panel comes from a Claude Code mod, a plugin that returns a tree of elements from a `ui.render` hook, and each figure is a `Text` element. The VS Code extension ignores four `Text` props, `size`, `mono`, `tabular`, and `hover`, and draws the element as if they had been left out. The terminal also ignores three of them: `size`, `mono`, and `tabular`.

Because both of the apps he uses skip those three props, Wei can't rely on them to make the totals legible. The wording and order of the figures have to be clear without that styling.